**Reply to a teammate: "The restored data is in place, can I start the server?"**

Not yet. Our self-hosted Claude Managed Agents stack runs on Docker Compose, and so far the backup sits in a separate `_restored` database. Stay in the old Compose directory for everything here.

Begin with the swap, which is two commands. The first renames both databases, and the second rebuilds the statistics that PostgreSQL plans queries with:

```bash
docker compose exec -T postgres sh -c 'psql -U "$POSTGRES_USER" -d postgres \
    -c "ALTER DATABASE $POSTGRES_DB RENAME TO ${POSTGRES_DB}_upgraded" \
    -c "ALTER DATABASE ${POSTGRES_DB}_restored RENAME TO $POSTGRES_DB"'

docker compose exec -T postgres sh -c 'psql -U "$POSTGRES_USER" -d "$POSTGRES_DB" -c ANALYZE'
```

Revoke any outdated credentials next. Then deal with scheduled deployments, because our backup is from a release that is 0.20.0 or later. You paused the nightly report deployment after the backup was taken, so the restored database has no record of that pause. The backup's schedule applies again, and the same goes for anything archived or edited later. Pause them all before a server comes up:

```bash
docker compose exec -T postgres sh -c 'psql -U "$POSTGRES_USER" -d "$POSTGRES_DB" \
    -c "UPDATE deployments SET paused = TRUE, next_run_at = NULL WHERE archived_at IS NULL AND NOT paused RETURNING id"'
```

Save what it prints, which is the list of IDs that the statement paused. If you ever do this on a Kubernetes deployment, run the same `UPDATE` while connected to `<database>` as `<role>`, the names in the connection string.

One more item for 0.20.0-or-later backups: dynamic workflow runs that were open at backup time resume and can repeat actions. End the unwanted ones with `cma-server sched` while the server is still down, following the documentation in the new release's archive.